**`prefix_binding_mismatch` as the migration metric**

`prefix_binding_mismatch` is the Claude API response entry for a thinking block whose earlier conversation was edited, and it is the only metric for harness edits in a preserved-thinking migration. The same response can hold `model_binding_mismatch` entries from a second check, raised when a conversation moves to a model that cannot read a block. Those do not enter the metric. Count them separately and state them in the report, because they still represent lost reasoning.